A service account can still belong to the default workspace after a removal request to the Claude API came back with 200. This happens when the membership being targeted is the implicit default-workspace one, as opposed to an explicit membership row: the API reports success, does nothing, and leaves the membership in place. Code that treats the status alone as confirmation of lost access would draw the wrong conclusion. The behavior is specific to how Delete Service Account Workspace Member (`DELETE /v1/organizations/workspaces/{workspace_id}/service_accounts/{service_account_id}`, a beta organization endpoint) handles the default workspace.